Slower requests, heavier token use, and hitting a subscription plan's session or weekly limit earlier than usual are expected in Claude Code when Claude is planning workflows automatically. A single prompt may produce a chain of dynamic workflows, each a script running many subagents: first studying the code, then changing it, then checking the result. The setting behind this is ultracode, and it affects all tasks in the session. For everyday work it should be switched off:

```text
/effort ultracode off
```